**Q: Since my MCP client's ID is a public URL, I assume it can't authenticate itself at the token endpoint. Correct?**

That assumption is mistaken. An MCP client that uses Client ID Metadata Documents, where an HTTPS URL pointing to JSON metadata is the client ID, MAY use `private_key_jwt` for client authentication, for example on requests to the token endpoint. This requires appropriate JWKS (JSON Web Key Set) configuration, as described in Section 6.2 of the IETF Client ID Metadata Document draft. In the MCP authorization specification, version 2026-07-28, the method is optional: the example metadata document there sets `token_endpoint_auth_method` to `"none"`.